`interrupt()` in the TypeScript Agent SDK never sends `cancel_queued`, the control request field that cancels pending messages along with an interrupt. As a result, the receipts it resolves with don't carry the optional `cancelled` list. That list comes with interrupts from clients that drive the Claude Code control protocol directly and set `cancel_queued: true`, which Claude Code v2.1.219 and later supports.

```typescript
type SDKControlInterruptResponse = {
  still_queued: string[];
  cancelled?: string[];
};
```